**Leaving the summarizer as it is**

A product may depend on summarizing older turns while retaining recent ones, or on swapping in a summary built in the background. Such a scheme can stay under Claude's preserved thinking (Opus 5.5 and later, among other models), at the price of the reasoning in the retained turns. The application can remove that thinking itself, deterministically and with a record of the removal. It can instead set a single Claude API request field to `drop_block`, once its other history edits are fixed. The reasoning lost is identical either way.